A principal investigator who studies blood cell maturation receives a slide deck from a collaborator, full of arrows predicting where cells are going. Before building experiments on it, she wants a checklist for judging whether the result is believable.

The arrows come from RNA velocity, which estimates future cell states from the balance of unspliced and spliced RNA. The veloVI reference in the scvi-tools skill of Anthropic's bio-research plugin names three signs of a good velocity signal. First, the streamlines, the flow lines drawn over the cell map, follow the expected differentiation. Second, latent time, a pseudotime derived from velocity, correlates with known biology. Third, the phase portraits, which the workflow plots for chosen genes, show clear dynamics. She can ask the collaborator for all three plots and compare the first two against what she already knows about how these cells mature.